A retailer has rebranded, and employees now have addresses at a new email domain. Keiko, the identity engineer, needs those addresses to reach Claude through the company's existing login system.

As a parent organization admin under centralized management, which is in beta on Enterprise plans, she adds and routes the domain on the Domains page of the company-level console at admin.claude.com:

1. Select "Add domain" and verify the domain. A verified domain can belong to only one parent organization.
2. Select the pencil icon in the SSO sign-in at column.
3. Select each identity provider the domain should sign in through, and clear any it should stop using.
4. Select "Save".

The change applies to sign-in as soon as she saves, so Keiko checks her selections before the last step.